Late on a Sunday, a student teacher types only "I need a science lesson for tomorrow." What will he be asked, and what will be assumed?

The `k12-lesson-plan-creation` skill, from Anthropic's anthropics/k12-teacher-skills repository, tells Claude to ask when key information for a science lesson is missing, in this priority:

1. Grade level, if missing.
2. Topic or standard, if missing.
3. Unit position, if it is helpful context.
4. State, if it cannot be inferred.

Claude is told to infer everything else. Three defaults are applied silently: NGSS as the standards framework, a lesson length of 45–60 minutes, and universal access design. If the student teacher mentions his state at some point in the conversation, the default framework is updated to match it.